**Prefill and truncated assistant turns**

Prefill is what a Messages API request amounts to when an assistant turn cut off by `max_tokens` is re-sent as the last message, and Claude 4.6 and later models reject it. Agent loops on Claude Platform, such as one using the beta advisor tool, can create this case by appending a truncated response to `messages` and sending again. Drop that turn and retry with a higher `max_tokens`, or, if it has no `tool_use` block, follow it with a new user message.